Contract-Factory — Sociétés & SIREN is a plugin listed on the Claude marketplace at claude.com. It lets a user look up official data on French companies, and the data comes from France's National Business Register, known in French as the Registre National des Entreprises (RNE). The listing's French tagline is "Infos officielles des entreprises françaises (RNE)", meaning official information on French companies from the RNE. The listing describes the plugin in both French and English.